**From `response.Container.ID` to the next request**

Holding a container id as a Go string is the starting point once a programmatic tool call is pending. The Claude API rejects the follow-up unless that id comes with it, yet the `Container` field is a union rather than a string. Wrap the id with `anthropic.String` and place it in the string member. That member is `OfString` on `anthropic.MessageCreateParamsContainerUnion`, and it is not beta.

```go
id := response.Container.ID
container := anthropic.MessageCreateParamsContainerUnion{OfString: anthropic.String(id)}
```